Stakeholders who were counting on an item that has since been deprioritized need to be told so directly. The rule applies when a product roadmap changes and work is lowered in priority to make room for something else. It is part of the step called "Acknowledge impact" in the guidance on communicating changes given by roadmap-update, a skill in Anthropic's product-management plugin.